After a month of testing, Greta's project has piled up old agent sessions. As the QA lead, she wants a cleanup script that throws away the scratch ones and files away the ones from finished test rounds.

The Anthropic Python SDK gives Managed Agents sessions two separate methods for this under the beta resource `client.beta.sessions`. `delete` sends DELETE `/v1/sessions/{session_id}` and returns a `BetaManagedAgentsDeletedSession`. `archive` sends POST `/v1/sessions/{session_id}/archive` and returns a `BetaManagedAgentsSession`, the same type that `retrieve` gives.

```python
deleted = client.beta.sessions.delete(scratch_session_id)
archived = client.beta.sessions.archive(finished_session_id)
```

`client` is the SDK client, and each method takes the session ID as its only argument. Since the two results have different types, Greta's script should not treat the value from `delete` as a session object.